**Getting Anthropic's access back depends on your setup tool**

An organization that removed a bucket's IAM roles and later wants to reuse that Amazon S3 bucket for Enterprise Frontier Safeguards (EFS, in beta) faces one of two situations. In the first, rerunning the tool brings the roles back, which is what a later apply does with Terraform. In the second, rerunning the deployment leaves Anthropic without access, and the Anthropic account team should be contacted before anyone selects the bucket for a workspace. That second case is CloudFormation.